After updating Claude Code, Kenji, a robotics researcher, finds a session called `mac-quiet-otter` among his sessions. He never chose that name, and it looks nothing like his project folder, so he worries that it isn't his.

The label comes from having Remote Control on. In Claude Code v2.1.349 or later with Remote Control on, an untitled session is listed under the name that claude.ai and the Claude app show for it, such as `mac-quiet-otter`. Both conditions apply: the version and Remote Control being on. The default display name for an unnamed interactive session is otherwise the working directory's name plus a two-character suffix, such as `my-app-3f`.

If Kenji wants a name that describes the work and that he can resume by, `/rename <name>` sets one during the session, and `claude --resume <name>` returns to it.